Downloading from the standalone Claude Science app is not a step in moving your work to Claude. It's meant for two cases: you can't add your work at claude.ai/move-claude-science, or you want your own copies, for example of older file versions. The download steps need access to the standalone app, which ended on December 16, 2026 (January 8, 2027 for Enterprise). If your organization has HIPAA compliance enabled, download or copy your skills and Specialists, because they don't come over.